The Zocdoc plugin for Claude, which lets users find doctors and book care from a chat, provides three tools. Its Claude marketplace listing gives their names as follows:

```
bookAppointment
findCare
searchProviderByName
```

These three names are the entries under the "Tools" heading on Zocdoc's page in the marketplace.